A digital flipbook collection that was deleted from a Flipsnack account by way of Claude can be recovered, because the deletion sends it to the Flipsnack trash, and restoring it from there is possible. Claude asks before it performs the deletion, since the action has a destructive marking. This is the delete behavior of the Flipsnack connector in the Claude marketplace.